**When is a correction worth writing down?**

Amara, a data scientist, writes a new permanent note for Claude Code every time it does something she dislikes. After a month her notes include dozens of quirks that never came up again.

The recommended approach for `CLAUDE.md`, the project file that Claude Code prepends to every turn, is the "two strikes" rule. A note goes in only the second time Claude has to be corrected on the same thing, since first-time issues are usually one-offs. If Amara tells Claude once to use a different plotting style, she fixes it in the conversation and moves on. If she has to repeat that correction, it earns a line in `CLAUDE.md`.

Timing helps too. She should update the file right after a session in which she corrected Claude twice on the same point, while the fix is fresh and takes a minute to record.